A crossword publisher inherited a clue-checking service pinned to `claude-opus-4-5-20251101`. The new maintainer wants to dial down its token spending, and wonders whether an older model like this offers any such control and whether it's worth the work.

Claude Opus 4.5 does support the effort parameter, which sets how many tokens Claude spends on a response and is sent as `output_config.effort` in the Messages API. It is the only extended-thinking-only model that does; there, effort works alongside the `budget_tokens` thinking budget. No other model limited to extended thinking accepts effort.

Claude Opus 4.5 is also deprecated on Anthropic-operated platforms, and Anthropic's model deprecations listing gives the retirement date and recommended replacement. Partner-operated platforms set their own retirement schedules, so a service hosted on one follows that partner's timeline. The maintainer can tune effort now and plan a migration in parallel.